**One kind of project for the shared brief, another for the files**

Noor leads a small design studio on the Team plan. She wants her three colleagues to work from the same project, and she also wants Claude to edit the files in a folder on her laptop. She wonders if a single project can do both.

It can't, because Cowork projects and claude.ai projects are different things, stored separately. A Cowork project lives only on her computer and can hold local folders, but it can't be shared with teammates. A claude.ai project lives in her Claude account and can be shared with teammates on Team and Enterprise plans, but it holds no local folders. Noor uses a claude.ai project for what the team shares and a Cowork project for the work on her laptop's folder.